**Directory or single file? Skills versus memory stores**

Most Managed Agents resources fit in one file when they are kept in a repository, and a memory store follows that rule: one YAML file, such as `memory_stores/notes.yaml`. Skills are the exception. Each one occupies a folder of its own, and the Anthropic CLI's `ant apply` (`ant` 2.18.0 or newer) expects `SKILL.md` at the top level of that folder. A skill named `pr-summary` is therefore laid out as `skills/pr-summary/SKILL.md`.